**Self-test: four calls to make in a Claude cost search**

Each situation arises in an eval-driven search for a cheaper configuration of a Claude-powered app. A "cell" is one model at one effort level, and the "incumbent" is the leading configuration.

**1.** The prompt climb on the frozen model is finished. A colleague proposes re-running every cheaper cell with the new prompt. What do you run?

*Answer:* One cell, the "down-left" re-probe. It is either one effort notch lower or one model tier lower at the effort that just passed. It takes over as the configuration to confirm only by passing under the incumbent's cost.

**2.** A cleanup round missed the cost bar that was named before it started. The team has ideas for more edits. Do you continue?

*Answer:* No. The bar was registered as a falsifier, so missing it marks the prompt lever as exhausted. Record the finding and close the lever.

**3.** The prompt got a light mechanical audit before the model × effort grid. Can you assume that the audit already rescued any cheaper cell that cleanup could rescue?

*Answer:* That is untested. The measured rescue of a failing cell followed a round-3, transcript-driven cleanup. An earlier program found audited cells scoring far above swap-only cells on the same eval, which is suggestive and no more.

**4.** One failure pattern persists through several rewrites. Must a wording exist that fixes it?

*Answer:* Not necessarily. In measured cost-reduction work, one newer model's failure mode turned out not to be addressable by prompt at all.